An elevator-inspection report drafter treats a successful registration call as the green light and routes a new service firm's jobs to Claude at once. The team wants a proper gate between the two steps.

Enterprise Frontier Safeguards (EFS), in beta on Claude Models on Google Cloud (Google managed), provides one in the end customer's user profile. The platform retrieves the profile and reads `programs.efs.status` before sending requests. In Python:

```python
import anthropic

profile_id = "uprof_011CZkZCu8hGbp5mYRQgUmz9"
client = anthropic.Anthropic()

profile = client.user_profiles.retrieve(profile_id)
print(profile.programs)
```

The C# and Go SDKs spell the field `Programs.Efs.Status`. A value of `active` means that the firm's requests can go out. With `pending`, the gate stays closed and the platform looks again later. A `rejected` status means that this end customer can't use EFS.